The write-up format of the `incident-triage-runbook` skill, in the "Ship Your First Managed Agent" workshop of Anthropic's anthropics/cwc-workshops repository, divides the agent's reply into two parts. The bottom line is a one-sentence root-cause statement. Of the rest, the runbook says: "Everything above that line is evidence. Keep it short; the long version goes in the postmortem doc." The triage reply is thus brief supporting evidence followed by the root-cause line.